A robotics IDE has a "deep investigation" button, and its home-made handler writes a notice into the conversation on every click, including double clicks and accidental ones.

`ModeAgent`, the agent class in Anthropic's Python orchestration mode example for the Claude API (model `claude-opus-5-6`), defers the notice instead:

```python
def set_mode(self, mode_on: bool) -> None:
    if mode_on == self.mode_on:
        return
    if not mode_on:
        if self._mode_announced:
            self._exit_pending = True
    else:
        self._exit_pending = False
    self.mode_on = mode_on
```

`set_mode(False)` sends nothing. It marks the `MODE_EXIT` notice as pending, and only when the mode was announced earlier. The notice travels as a mid-conversation system message after the next user turn. Repeating the current value is ignored, and re-enabling before that turn cancels the exit. Verify that your model and platform support mid-conversation system messages.